A freelance copywriter has just installed the Marketing plugin from Anthropic's `knowledge-work-plugins` repository. A client who sells standing desks wants to know how other makers pitch theirs, and the copywriter isn't sure how to start that kind of research.

There are two ways to trigger the plugin's `competitive-brief` skill. The first is the slash command:

```
/competitive-brief
```

Its argument hint is `"<competitor or market segment>"`, so the copywriter can follow the command with a rival's name or with a segment such as standing desks. The second way needs no command: the skill also applies when the user asks for a competitive analysis, competitor research or a market comparison. Either route leads to a structured analysis comparing positioning, messaging, content strategy and market presence.